On a whiteboard diagram for a crossword-hint generator, a developer has drawn one box labeled "Anthropic checks it" and pictures an employee reading every hint. That box should be two boxes.

The first stage on Claude Platform is automated safety monitoring. These systems check prompts and responses for misuse. The check is fully automated, so no person sees the content at this step.

The second stage is Anthropic Human Review. A small, specialized team of approved reviewers at Anthropic can review what the automated monitoring finds, and that team alone does this review. It happens only while Anthropic Human Review is on, which is the default for new workspaces that use Anthropic-managed storage.

The corrected diagram shows a machine check first, followed by a conditional arrow to the reviewers, marked "only while Anthropic Human Review is on."